Implementing summary indexed documents, an advanced retrieval-augmented generation (RAG) approach for searching a document collection, takes two uses of Claude. Begin by having Claude produce a concise summary for every document in the corpus, one summary each. Then give Claude the query being asked and have it rank how relevant each summary is to that query. The ranking is performed on the short summaries that the first pass created.